**I'm curious how an investment bank ended up on a toolkit built on top of a coding agent. What led OffDeal to the Claude Agent SDK?**

OffDeal was looking for ways around context limits and had started investigating custom compaction, auto-summarization and structured note-taking. Then the team came across an early blog post about the Claude Agent SDK, a collection of tools for building agents on top of Claude Code. CEO Ori Eldarov saw an analogy with programming: "It seems like this is a solved problem with coding when you're traversing super large codebases. How different is really traversing a bunch of files on different buyers from that?" The SDK's built-in context management, including subagent orchestration and automatic compaction, meant the team could stop building workarounds and focus on banking workflows.